**Q: IT pushes Claude Code policy to all our laptops through MDM. I assume that follows me when I launch a cloud session from that laptop?**

That assumption is wrong. Claude Code settings deployed to your device, whether through MDM or through managed settings files, stay on the device and don't reach the cloud environment where the session runs.

What a cloud session does fetch at startup is your organization's server-managed settings, which come from Anthropic's servers. Those apply except in Claude Tag sessions and on a self-hosted runner that uses Amazon Bedrock or Google Cloud's Agent Platform. In a self-hosted environment, where sessions run on your organization's own runners, sessions additionally read the managed settings file in the runner image.